`[tool_result_1, tool_result_2]` is the shape of a correct reply when a Claude Messages API assistant turn contains two `tool_use` blocks (tool calls). Both results sit in one user message, which maintains parallel tool use:

```json
[
  {"role": "assistant", "content": [tool_use_1, tool_use_2]},
  {"role": "user", "content": [tool_result_1, tool_result_2]}
]
```

The wrong version answers the same assistant turn with `{"role": "user", "content": [tool_result_1]}` and then a separate `{"role": "user", "content": [tool_result_2]}`. That layout reduces how often Claude makes parallel calls. The block names here are placeholders for full blocks.